**Why sessions from other git worktrees show up in a listing**

A developer who lists past sessions for a directory inside a git repository with the TypeScript Agent SDK also gets sessions from all worktree paths, without having asked for them. This comes from the `includeWorktrees` option of `listSessions()`, which is `true` unless changed. The behavior depends on `dir` pointing somewhere inside a git repository. Passing `false` turns the option off:

```typescript
import { listSessions } from "@anthropic-ai/claude-agent-sdk";

const sessions = await listSessions({
  dir: "/path/to/project",
  includeWorktrees: false
});
```